**My designed helical miniproteins outscore the real PD-L1 binders in the Binder Gauntlet screen. Doesn't that mean they're better binders?**

No, the Binder Gauntlet guide in Anthropic's anthropics/life-sciences repository tells you to expect exactly that: designed helical miniproteins score above real binders on this screen because of how they are built. The back-tests in `backtests.md` show the limits. On PD-L1, a three-program screen kept all thirteen public negatives below 0.25 and found natural and engineered PD-1. It also missed the binding domains of three of the four marketed anti-PD-L1 antibodies tested, and it could not tell a micromolar partner from a picomolar one. The guide asks you to read your own dossier against these results.